An existing Legacy ZDR (Zero Data Retention) arrangement is worth checking before setting up anything new for Claude Opus 5.6, because the organization might be able to use the model under it. The question matters since Claude Opus 5.6 comes with a 30-day data retention requirement unless the organization qualifies for ZDR on it. Another route is open to eligible organizations: they can use the model through the beta offering called Enterprise Frontier Safeguards (EFS).